A tabletop-game rules referee on Claude Haiku 4.5 logs whether each reply included reasoning. Most do, but a steady slice arrives with none, even though every request asks for it and all of them succeed.

The app uses extended thinking (deprecated, thinking type `"enabled"`). Under it, Claude thinks at the start of each assistant turn that isn't prefilled, and the Claude API serves a request with thinking off in two cases. One is a prefilled response, where the developer writes the first part of Claude's reply, on models that accept prefill. The other is a request whose final assistant turn doesn't begin with a thinking block.

So the developer checks the affected requests for both. If the app supplied opening text such as "Ruling:", removing that prefill lets thinking run. If the final assistant turn starts with something else, it needs its thinking block first.